Changing a price or a service on a business website by chat, having replies to new enquiries drafted in Claude, putting quote forms on the site and using the business's own domain are four features that a single Claude marketplace listing claims for its plugin. The listing belongs to Business Websites by Sitelas, which is meant for local businesses that build and run their website from Claude.